A QA lead at a publishing firm reviews prompts and replies through her team's tracing tool. Some spans show no message text, and others stop partway through a long manuscript excerpt. She suspects the exporter is dropping data.

Both symptoms match how Claude API and Anthropic SDK OpenTelemetry spans handle content. Attributes tagged Content appear only on spans with Full content, and that rule applies to SDK spans and API spans alike. When the content is too large, the SDK and the API shorten it to fit the content limits and set `anthropic.content.truncated` to `true`. Checking that flag tells her whether a cut-off excerpt was shortened on purpose.

There is a third reason text can be missing. If Anthropic's safeguards withhold content from a response, the API's spans leave that content out as well.